**`decision: "block"` in a `TaskCompleted` hook**

`{"decision": "block", "reason": "..."}` is a JSON response that a Claude Code `TaskCompleted` hook can return while a task is being marked as completed. It keeps the task open. Claude receives the text of `reason` and continues working, which makes that field the place to state the unmet requirement:

```json
{"decision": "block", "reason": "Tests are still failing"}
```